**Agent settings and session settings in Claude Managed Agents (Ruby)**

Managed Agents divides configuration between two objects. The agent is persistent: it is created once and reused by ID. The session is one run of that agent, and it receives the inputs that the run needs. An MCP integration shows the division clearly.

On the agent go the model, the MCP server declarations and the tools. A server entry has a `type`, a `name` and a `url`, and it carries no authentication. An `mcp_toolset` entry in `tools` points back to the server through its name. The built-in toolset, `agent_toolset_20260401`, can sit beside it; here its default permission policy is `auto` and both web tools are disabled.

```ruby
agent = client.beta.agents.create(
  name: "GitHub Assistant",
  model: :"claude-opus-5-6",
  mcp_servers: [{type: "url", name: "github", url: "https://api.githubcopilot.com/mcp/"}],
  tools: [
    {
      type: "agent_toolset_20260401",
      default_config: {permission_policy: {type: "auto"}},
      configs: [{name: "web_fetch", enabled: false}, {name: "web_search", enabled: false}]
    },
    {type: "mcp_toolset", mcp_server_name: "github"}
  ]
)
```

On the session go credentials and mounted files. A vault stores credentials for MCP server URLs, and `vault_ids` attaches one or more vaults at creation. An uploaded file is mounted through `resources`, which names its file ID and mount path.

```ruby
session = client.beta.sessions.create(
  agent: {type: "agent", id: agent.id, version: agent.version},
  environment_id: environment.id,
  async_tools: {type: "enabled"},
  vault_ids: [vault.id],
  resources: [{type: "file", file_id: file.id, mount_path: "/data.csv"}]
)
```

Here `vault` and `file` were created earlier, and both calls use the SDK's `client.beta` namespace.